**`cred` and `credential` in an srt-proxy allow verdict**

`cred` and `credential` are fields a decider process can put in an allow verdict to `srt-proxy`, the standalone proxy of Anthropic Sandbox Runtime. `cred` names the credential's class and `credential` carries its value, 1–8 KiB of printable ASCII with no spaces. The credential is for that one request only, and the two fields are sent together or not at all.

```json
"cred":"api","credential":"<1-8 KiB of printable ASCII, no spaces>"
```

Before attaching it, the proxy removes every credential header the client sent: `authorization`, `proxy-authorization`, `cookie` and `x-api-key`, in any spelling.